To keep a long conversation with Claude Opus 5.6 going while the API summarizes old turns, a Python program makes one beta Messages API call and saves the reply into its history:

```python
client = anthropic.Anthropic()
messages = [{"role": "user", "content": "Help me plan a data migration"}]

response = client.beta.messages.create(
    betas=["compact-2026-01-12"],
    model="claude-opus-5-6",
    max_tokens=16000,
    messages=messages,
    context_management={"edits": [{"type": "compact_20260112"}]},
)
messages.append({"role": "assistant", "content": response.content})
```

The last line preserves any `compaction` block, which contains the summary. The `betas` value and the `compact_20260112` edit enable the beta feature called threshold compaction.